Gareth copied a colleague's Claude Code settings onto his new account. The file names Fable as the model that reviews Claude's work, but no review ever happens, and choosing Fable by hand doesn't stick.

```json
{
  "advisorModel": "fable"
}
```

This setting controls the advisor tool, a deprecated feature that lets Claude consult a second model. On some plans Fable bills to usage credits, and the account must first consent to that billing. Until Gareth accepts, Claude Code doesn't save Fable as the advisor when he types `/advisor fable` or picks Fable in the `/advisor` picker. The picker points him to `/model fable` instead. With Fable already saved as `advisorModel`, Claude Code sends requests without the advisor.

The fix is to run `/model fable`, choose to continue on Fable (which also saves Fable as his selected model), and then select Fable as the advisor.